**Q:** Our internal service wants two things: a key in `X-Api-Key` and a token in `Authorization`. My plan is to store the key as a Claude Tag Bundle credential and let Claude send the token itself. OK?

**A:** That plan loses the token. Once Claude's request matches a Bundle credential of a type the Claude Tag API manages (`bearer`, `basic`, `gcp_service_account_key` or `oauth2_jwt_bearer`), Claude Tag drops whatever `Authorization` header Claude sent. It does so even when the credential sets only a different header, such as `X-Api-Key`. A `bearer` credential takes a list of headers, so put both in it and Claude Tag adds both. The Claude Tag API is in beta and open to Claude Enterprise organizations only.